A tech lead finds that her company's Zoom service is several releases behind and plans to jump straight to the newest one. She asks what a careful move looks like.

The Rivet SDK runbook in the partner-built Zoom plugin, in Anthropic's `anthropics/knowledge-work-plugins` repository, sets three practices for upgrading `@zoom/rivet`, and notes elsewhere that SDK and API names can drift by version.

On each upgrade, all module constructors and their options should be revalidated. When module or type names change, the app should keep compatibility shims, which are thin layers that let code written for an old name continue to work. Finally, the changelog should be reviewed version by version, from the current deployment to the target.

For her team, that last rule means reading the entries for every intermediate release, not just the one being installed.